An engineering manager at a logistics startup asks, midway through a restructuring of their agents, where the model spend is going. Two subagents have been merged, another is being folded into the main loop, and the plan still has open rows.

The single-agent-loop skill from Anthropic's single-agent-loop-kit repository has a command for this question, with a condition attached. In its words, `/claude-api cost-optimize` "profiles spend once the design has settled." With merges and folds still pending, her team's design has not reached that point, so the profiling comes later.

In the meantime, the skill's own scripts give per-change numbers. `scripts/compare.py` puts two eval runs side by side on task completion, latency, model calls, tokens and cost, and `scripts/estimate.py` estimates the tokens the next run will use from a run already measured.